Mei replaced her team's tunnel credential on Monday, and everything kept working. On Thursday the server was rebooted for updates, and the tunnel's connector could no longer connect. Its configuration file still held the value from last month.

This matches how the Rotate Tunnel Token endpoint of the Claude API's Tunnels API works. `POST /v1/tunnels/{tunnel_id}/rotate_token` invalidates the current connector token for new connections but leaves established connections in place, which is why nothing failed on Monday. A connector restarted after rotation must use the new value, since the old token is no longer valid for a new connection.

Mei updates the configuration with the `tunnel_token` value from the rotation response. The Tunnels API is in research preview, needs the `anthropic-beta: mcp-tunnels-2026-06-22` header, and may change without a deprecation period.